**Q: How much access should an agent's service account get?**

A: Only what the agent's function needs. Anthropic's "Zero Trust for AI Agents" guide prescribes "Least Agency and deny by default, at all times," meaning agents access only the systems necessary for their function. The guide says the best way to achieve this is to limit the access of the accounts provided to agents.

In its example of database access via API with certificate-based authentication, access is limited to read unless the agent needs write, and read access covers only the data necessary for its duties. If the agent were compromised or the credentials stolen, the blast radius (the damage that could follow) would be severely limited.